**Q: A client sent my MCP server `"elicitation": {}` with nothing inside. Does that mean it supports every mode, or none?**

Neither: it means form mode only. In the 2026-07-28 Model Context Protocol (MCP) specification, an empty capabilities object is equivalent to `{ "form": {} }` for backwards compatibility.

```jsonc
{
  "_meta": {
    "io.modelcontextprotocol/clientCapabilities": {
      "elicitation": {}, // Equivalent to { "form": {} }
    },
  },
}
```

A client that declares the `elicitation` capability MUST support at least one mode, `form` or `url`, so the declaration never means "none." Servers MUST NOT send elicitation requests in modes the client does not support, so your server can ask this client's user for input through a form but cannot send it a URL mode request.